**Claude Code on Amazon Bedrock**

Claude Code on Amazon Bedrock is the configuration in which Claude Code runs through Amazon Bedrock and uses the Claude models available to an AWS account. For the Claude Code CLI and the IDE extensions, there are two ways to set it up. The login wizard walks you through the Claude Code side interactively. The manual setup configures Amazon Bedrock through environment variables instead. The **Code** tab of the Claude Desktop app is a separate case, because there the app itself has to be configured for Amazon Bedrock.